A university's operations director wants only the research office to try handing tasks to Claude this term, while everyone else keeps plain chat. The university is on an Enterprise plan, and members still see **Chat** and **Cowork** as separate options.

The main switch for Cowork works like this:

1. Sign in to Claude as an Owner or Primary Owner.
2. Open **Organization settings > Cowork**.
3. Under **Cowork**, turn **Enable for your organization** on or off.

The same steps apply on Team plans. That switch covers the entire organization at once, so by itself it cannot single out one office. For a limited pilot, the director uses an Enterprise feature: groups and custom roles, which let an Enterprise organization enable Cowork for specific teams such as the research office.